**Directory listing versus private distribution of an MCP server**

Getting an MCP server into the directory takes one of two forms. The developer can build it as a remote MCP server, which reaches people on every surface, or can keep it local and include it in a plugin. When no listing is wanted, and a local server only has to reach internal users or a private audience on Claude Desktop, the fitting package is an MCP Bundle (MCPB). The directory has stopped accepting `.mcpb` submissions.